For a crime fiction research tool, the developer wants another model to take over when a request is refused. The tool also runs slow archive pulls as async tools. Should the backup models be listed by hand, or left to the API?

Server-side fallback on the Claude Messages API offers both, and they differ whenever a request has the wait tool, a running result (a call is still in progress), or a late result (its outcome sent afterward).

An explicit `fallbacks` list is strict: each model in it must support async tools, or the request returns a 400 error. The other choice filters:

```json
"fallbacks": "default"
```

Here the API skips fallback models that don't support async tools. If no fallback model remains for the refusal's category, the refusal stands, so the app still needs a way to show a refusal to the writer.